Caching comes first when a Claude app without an eval needs to cost less. Input trimming follows, then agent-loop hygiene, then output, then batch, then effort. One lever is held back until all six have been worked, because with no eval to measure quality it carries more risk than any other change. That final lever is the model swap, the move to a different Claude model.